Oluwaseun, Primary Owner of a fintech team's Team plan, can already see how often developers use Claude Code. Now he wants GitHub shipping activity compared with and without the tool, and the dashboard shows none of it yet.

That comparison comes from contribution metrics (public beta, Team and Enterprise plans), which need extra setup:

1. Install the Claude GitHub App (github.com/apps/claude) on the organization's GitHub account.
2. Log in as an Owner or Primary Owner.
3. Go to Organization settings > Claude Code (claude.ai/admin-settings/claude-code).
4. Enable the Claude Code analytics feature if it isn't already on.
5. Toggle on **GitHub analytics**.
6. Select the GitHub organization or organizations to include in the comparison.

The feature requires GitHub Cloud. It isn't available to Console users or to organizations with zero data retention (ZDR) enabled for Claude Code.